**Install, import and env var for Anthropic managed Claude on Google Cloud**

*Python. I need the pip command, the class name, and a way to keep the workspace ID out of my code. Also, is it beta?*

For Claude Models on Google Cloud (Anthropic managed), the Anthropic Python SDK provides `AnthropicGoogleCloud`, and yes, that client is in beta. The extra is spelled with an underscore:

```bash
pip install "anthropic[google_cloud]"
```

```python
from anthropic import AnthropicGoogleCloud
```

To keep the workspace ID out of code, set the `ANTHROPIC_GOOGLE_CLOUD_WORKSPACE_ID` environment variable. The alternative is passing `workspace_id` to the constructor. Check which offering you are on before installing, because Claude Models on Google Cloud (Google managed) uses a different class, `AnthropicVertex`, with the `vertex` extra.